**Scratch checks and committed tests under the Claude Fable 5.1 scope instruction**

Anthropic's scope instruction, which limits unrequested extras from Claude Fable 5.1, treats verification and committed tests differently. Verification is unrestricted, and throwaway scripts are fine. Committed tests need one of two justifications and have a size guideline:

```text
Verify your work however you like; scratch scripts and quick checks need not be kept. Commit tests only where the task asks for them or this repository already keeps tests for this kind of change, sized like the neighboring test files — roughly one focused test per stated behavior — and don't turn scratch checks into additional permanent test files.
```